A newly hired finance manager at a printing company asks who approves rush orders and hears two different answers. She wants a reply she can trace to something written, and she also has to advise the owner on whether to change the approval step. The company already uses FDE App, a Claude marketplace plugin described as a Forward Deployed Engineer for a company.

The component for her case is "consult." The plugin's listing says that consult answers questions about the company from its saved library with the document cited. She would put the rush-order question to consult, and an answer drawn from the library would name the document behind it, which she can read herself. The listing also says that consult advises on decisions and that it maps, plans and scopes changes, so her second question, about changing the step, goes to the same component.